**Reply to an engineering lead: why the Claude sweep table has so many rows**

You asked why I am not simply lowering the effort level on our research agent and timing the result. We approved a budget to weigh many latency changes against each other on our eval, and for that purpose model, effort and thinking count as a single space on the Claude API. A bigger model at lower effort can come out ahead of a smaller model at higher effort on both axes. The opposite result is possible as well, so I measure the three settings jointly.

Here is how the rows arise. I took every current-generation model our account can call. For each, I listed the effort levels that the model accepts, and then the thinking settings it accepts, out of on, off and up-front thinking off. One row is one combination of the three, which I call a configuration. The accepted values come from the current Models Overview, Effort Parameter and Thinking documentation, read model by model.

You also asked about testing our other latency ideas in the same runs. They wait. During this sweep every other lever stays at its baseline setting, the baseline being the setup that all candidates are compared with.

The extra columns exist because our agent runs subagents. Their model and effort make up a separate axis, and I search it by the same method as the main model's. The cost limit per task that you set applies to the whole configuration, so a row is judged on the main model and its subagents together.